**Model error after rerouting a request in a Claude Code mod**

A model error on a request that your mod redirected using an alias like `haiku` can come from the Claude Code version: releases before v2.1.309 sent the alias exactly as written. Either move to v2.1.309 or later, or supply a full model id. The redirect itself is done by copying the event with a new `model` and handing it to `next` inside a JavaScript `turn.step` generator hook. Here only subagents' requests, marked by `e.agentId`, are rerouted.

```javascript
on('turn.step', async function* ($, e, next) {
  if (e.agentId) return yield* next({ ...e, model: 'haiku' })
  return yield* next(e)
})
```